**Reviewing a pull request for a pip-installable library that depends on `anthropic`. The author handled the 1.x Python SDK upgrade by calling `httpx2.alias_httpx()` on import. Approve?**

Request changes. That call alters how `httpx` and `httpcore` resolve for the whole process, which belongs to whoever runs your library. It is for applications only, and a library must not add it to its import path on behalf of its users.

Migrate the library by editing imports to `httpx2`, the maintained fork of `httpx` used by `anthropic` Python SDK 1.x. In a module that uses `httpx` only for the SDK, one line is enough:

```python
import httpx2 as httpx
```

Where a module also calls other services with `httpx`, import both packages and switch only the SDK-bound objects to `httpx2`.